**`tools.mcp_toolset.default_config.enabled`**

`default_config.enabled` is a Boolean in the `mcp_toolset` entry of `anthropic_beta_agent`, the Managed Agents agent resource in the Anthropic Terraform provider. It sets whether the tools from an MCP server are enabled by default, and it defaults to true if not specified. Removing the attribute from a configuration keeps the current value. Editing or moving the list entry, however, can reset it.

```terraform
mcp_toolset = {
  mcp_server_name = "example_server"
  default_config  = { enabled = false }
}
```